**Q: Zoom Video SDK, Linux. How do I hand a video frame off for background processing?**

Use reference counting. In the Zoom plugin's Linux Video SDK guide (Anthropic's knowledge-work-plugins repository), each raw frame arrives in `onRawDataFrameReceived` as a `YUVRawDataI420*`. To process it asynchronously, first check `data->CanAddRef()`. If that returns true, call `data->AddRef()` and queue the frame for background processing. Call `data->Release()` later, once processing has finished.

```cpp
// Reference counting for async processing
void onRawDataFrameReceived(YUVRawDataI420* data) override {
    if (data->CanAddRef()) {
        data->AddRef();

        // Queue for background processing
        processing_queue_.push(data);

        // Later, after processing
        data->Release();
    }
}
```

The snippet shows `Release()` in the same block as the other calls, but its comment places that call after the queued work is done.